Mateo is writing a tool for Anthropic's Python SDK that a model can call to read a file. Sometimes the requested file will not exist. He considers that a normal outcome, and he wants the model to be told that the call failed.

The CLAUDE.md contributor guide in anthropics/anthropic-sdk-python gives the convention: tools raise `ToolError` for an expected failure. The SDK's tool runner then sends that error to the model as an `is_error` result, which is a tool result marked as an error. Mateo raises `ToolError` in the branch that handles the missing file, and the runner takes care of delivering it.

If he later raises the same failure from more than one place, the guide asks for a named subclass of `ToolError`, one per failure.